**Q: Which call actually creates the exchange accounts in Tres, and what comes back?**

Step EX-6 of the `tres-wallets-upload` skill, part of the TRES Finance plugin for Claude Code, calls the `updateBatchInternalAccounts` mutation through the TRES MCP server. It processes all queued accounts in a single batch call where possible.

```graphql
mutation UpdateBatchInternalAccounts($internalAccounts: [InternalAccountInput]) {
  updateBatchInternalAccounts(internalAccounts: $internalAccounts) {
    internalAccounts {
      id
      name
      identifier
      parentPlatform
      status
    }
    validationResults {
      iaIdentifier
      validationResult {
        issueType
        errorMessage
      }
    }
  }
}
```

The response has two parts. `internalAccounts` gives each account's id, name, identifier, parentPlatform and status. `validationResults` gives an `iaIdentifier` with an `issueType` and `errorMessage`, which the skill tells Claude to surface for failed accounts before offering a retry.